Claude Code's PowerShell installer for Windows needs to write to the folder `%USERPROFILE%\.claude\downloads`. Antivirus software may be scanning a half-downloaded binary there, or a previous install attempt may not have ended yet, and these are the usual reasons that the write fails. In that case the installer stops and prints `Failed to download binary: The process cannot access the file ... because it is being used by another process`.